**What retention setting does a workspace need before it can take a CMEK key?**

One of two conditions must hold. On Claude Platform, you can attach a customer-managed encryption key (CMEK) only to a workspace that has **Standard data retention**, which is 30 days, or to a workspace that uses Enterprise Frontier Safeguards (beta).

This is how CMEK constrains zero data retention (ZDR): a workspace that meets neither condition can't have a key attached. If some of your workspaces use ZDR, check each one against those two conditions before you plan which workspaces get a key.